Kofi researches suppliers for a furniture importer. Last week Claude was opening vendor websites beside him in Cowork; now it no longer does, and he has gone back to pasting page text by hand.

The feature he relied on is Cowork's in-app browser, which lets Claude open and use websites in a browser pane during members' Cowork sessions. It can be enabled or disabled for the organization. After it is disabled, Claude can no longer open or use websites in a browser pane during those sessions. Kofi's administrator can check for such a change with the Claude API endpoint `GET /v1/compliance/activities`, filtering `activity_types[]` on `org_cowork_browser_pane_disabled` and `org_cowork_browser_pane_enabled`. If the latest of those records is the disabled type, the cause is an organization setting, and the record's `actor` shows who changed it.